Which version do members get right after a plugin is first uploaded to a Claude Enterprise organization? The uploaded one, because the initial version becomes the served version in the same request that creates the plugin. The resulting plugin is organization-owned, and its object comes back in the response. That request is `POST /v1/organizations/plugins` in the Plugins API. It is authorized by the `write:plugins` scope and accepts only uploads that satisfy the upload requirements.